Screening deals, moving from diligence to IC (the investment committee), monitoring a portfolio, and handling reporting and LP (limited partner) communications are use cases at private-markets firms that Claude can address in Office applications. How Claude operates within Excel, PowerPoint, Word and Outlook, and across those four applications, to support such work is one subject of Anthropic's on-demand webinar "Claude for Investing Teams."